**Q: NumbersGame Ramp spend totals: what breakdowns, and does it lump currencies together?**

The NumbersGame Ramp plugin for Claude gives exact Ramp spend totals along five dimensions: department, merchant, person, GL account (general ledger account) or month. It does not lump currencies together, since the listing says the totals never mix currencies. An accounting firm would reach this by asking Claude something like "Where did the money go?" about a client whose Ramp business is connected through Numbers Game. Among the plugin's listed tools is `ramp_spend_summary`. Because the plugin is read-only, asking for totals changes nothing in the client's Ramp business.